An unreadable figure gets labelled unreadable, with no guessed value put in its place, and a result with nothing in it gets labelled empty instead of being shown as zero. These two commitments make up the "No invented numbers" principle that the README of Claude for Manufacturing, Anthropic's plugin of skills for plant work, sets for those skills.